**Going wider or asking for advice: two extensions of a single agent**

An agent in Claude Managed Agents is a persisted config (model, system prompt, tools, MCP servers, skills), and a session is one run that references it. A single agent can fall short in two different ways, and the platform has a separate feature for each.

The first shortfall is breadth. Hundreds of documents to get through, or many sources to draw on, make a job too wide for one agent. Dynamic workflows address this case. The agent starts a workflow run, which is a background job that puts many agents to work in phases. The feature is on for every team.

The second shortfall is a hard question in the middle of the work. Here the session needs to consult another model while its turn is still in progress. The advisor provides that, and its configuration names the model to consult.

Both features are switched on in the same place, the agent's `multiagent` object, and both use the value `type: "enabled"`:

| Need | Feature | Entry in `multiagent` |
|---|---|---|
| Many agents, in phases, in the background | Dynamic workflows | `workflows: {type: "enabled"}` |
| Another model to consult mid-turn | Advisor | `advisor: {type: "enabled", model}` |

The entries differ in one visible way: the advisor's carries a `model` next to its `type`, while the workflows entry as written here has only `type`.

Two cases show the split. A request to compare the terms of 600 supplier contracts is a breadth problem, so it points to a workflow run. An agent that is halfway through one refactoring and has to pick between two approaches has a single question to settle, so it points to the advisor.